**Moving to fullscreen mid-conversation and keeping it that way**

Suppose you are partway through a Claude Code conversation, the display is flickering, and you want fullscreen rendering without losing the conversation or repeating the change next time. One command covers both needs. It relaunches your conversation with its content intact and stores fullscreen as your preference, so future sessions open that way, except when a fullscreen start fails. The command is `/tui fullscreen`. Users in screen reader mode get an explanation in place of the switch, unless they are in an attached background session.